**Q: I added a skill while my TypeScript Agent SDK session was running. Do I need to kill the session so it picks that up? Same question for plugins and output styles.**

The session can stay up. The `Query` object has three methods that re-read from disk so mid-session additions and edits reach the running session:

- `reloadSkills()` (Agent SDK v0.3.163 or later) resolves with the skills available after the reload.
- `reloadOutputStyles()` (v0.3.261 or later) resolves with the available style names.
- `reloadPlugins(options?)` (v0.2.85 or later) resolves with the session's commands, subagents, plugins and MCP server status.

```typescript
const skills = await q.reloadSkills();
const plugins = await q.reloadPlugins();
```

Two `reloadPlugins()` options arrived later: `holdOnCacheImpact` requires v0.3.268 or later, and `addPlugins` requires v0.3.301 or later.